Event deltas, the Claude Managed Agents feature that previews an agent's response text during generation, are available on four platforms: the Claude API, Amazon Bedrock, Claude Platform on AWS, and Claude Models on Google Cloud (Anthropic managed). The status is beta on each of them, and using the feature requires the `managed-agents-2026-04-01` beta header.